Confirming that a document generated with Claude's Skills downloads properly takes five steps in the Skills Cookbook. Run the notebook cell that generates the file, look for a `file_id` in the response, use the `download_all_files()` helper, verify that the file appears in `outputs/`, and finally open the file in its native application to validate it. The claude-cookbooks guide skills/CLAUDE.md lists this sequence as the common task "Testing File Download".